**The `profile_exclusion_read_grant` error**

`profile_exclusion_read_grant` is the error with which `initialize()` in Anthropic Sandbox Runtime (srt) on Windows (alpha) rejects a session whose requested paths reach an excluded one. The rejection comes before anything is granted. Paths are compared with the exclusions recorded with the user-profile read grant, built-in and added, after resolving links, junctions, short names and case. `srt-win acl grant` makes the same check itself. When no profile grant is recorded, none of this applies, because nothing in the profile is readable by default then.